**Q: There are two storage settings on our workspace in the Claude Console. Which do I touch when pointing Enterprise Frontier Safeguards at a different bucket, and should I clear the old one beforehand?**

**A:** Leave the old bucket selected until you replace it. Taking it off the workspace first can send new Sealed Safety Data to Anthropic-managed storage. For Enterprise Frontier Safeguards (EFS, beta), once the new customer-owned bucket is created and connected, do this in each workspace that uses the old one:

1. Select the new bucket under **Sealed Safety Data storage**.
2. If the workspace also uses the old bucket under **Safety Case and Transcript storage**, select the new bucket there too.
3. Save.

The change doesn't apply immediately, so keep the old bucket and Anthropic's access to it.